**At Impel, is Claude Fable mostly used by the engineers?**

Yes. Anthropic's case study on Impel, a company that builds AI solutions for automotive dealers and OEMs, puts engineering's share of Claude Fable usage at roughly 70 to 80%, and that share goes to code generation. The remainder of Fable usage at Impel is knowledge work, specifically tasks where reasoning is the bottleneck. One instance of that second category comes from Chief of Staff Benjy Kest, who had Fable map Impel's Salesforce system. The 70 to 80% range is an approximation, and it describes how Fable usage is divided at Impel alone.